Anthropic's description of its October 20, 2026 Claude for Financial Advisors webinar names three things a wealth management firm needs to know before it turns on Cowork and connects it to the firm's CRM, custodian and portfolio systems. The firm needs to know exactly how client data is handled, what its admins control, and how the product fits its compliance obligations.